The binder-gauntlet thresholds reference in anthropics/life-sciences describes pharmacokinetics (PK) by size. Proteins well below albumin (67 kDa) are renally filtered, with a practical cut-off of about 30–50 kDa, so unmodified small proteins clear in minutes to hours. Ecallantide (7 kDa) has a half-life of 2.0 h and anakinra (17 kDa) 4–6 h. The reference states that no validated sequence-to-PK model exists for non-antibody proteins and that half-life is set by format, such as Fc fusion, albumin binding or PEG/PAS/XTEN.